**Incident review: a proxy change that broke memory writes for a Managed Agents assistant**

*Background.* Our travel-planning assistant runs on Claude Managed Agents through the Claude API. It saves each user's preferences in a memory store, the beta feature that lets an agent carry information from one session to the next. All outbound traffic goes through an internal proxy that attaches beta headers. A beta header is how a request to Claude Platform opts in to experimental features and new model capabilities before they become part of the standard API.

*What happened.* An engineer simplified the proxy so that it stamped `managed-agents-2026-04-01` on every Managed Agents request. The memory service already set `agent-memory-2026-07-22` on its own calls, so each memory store request left the proxy carrying both values, and each one came back with a 400 error.

*Cause.* The Claude API rejects a memory store call that sends the two headers together. On such calls `agent-memory-2026-07-22` replaces `managed-agents-2026-04-01`; it is not added next to it. Session endpoints, including the call that attaches a store to a session, do use `managed-agents-2026-04-01`, so the proxy has to choose by endpoint.

*Fix.* The proxy now sends `agent-memory-2026-07-22` alone on memory store requests and keeps `managed-agents-2026-04-01` for session requests.

*Follow-up for other platforms.* The same proxy bug would have produced the same 400 on Claude Platform on AWS and on Claude Models on Google Cloud (Anthropic managed), which also require `agent-memory-2026-07-22` for memory stores and refuse the pair. Amazon Bedrock needs its own rule: memory store requests there use `managed-agents-2026-04-01`, and `agent-memory-2026-07-22` should not be sent.